In best-effort mode, the Claude API does not return the 400 fallback credit error that otherwise meets Messages API requests redeeming a fallback credit from a `limited` cloud sandbox in Claude Managed Agents (beta). That error is the one whose message includes `cannot be redeemed from a sandbox with restricted network access; retry without it`. The mode also affects cost: a retry without an appended assistant message runs at the normal price.